**Q: I'm new to all this. Claude Desktop keeps mentioning an "SSH sign-in helper" when my remote session fails. What is that, and what stops working without it?**

The SSH sign-in helper is a program that shows the prompts from the device's OpenSSH client. Two error cards concern it:

* "This computer won't start Claude's SSH sign-in helper" means that the operating system blocked the program.
* "Claude's SSH sign-in helper isn't working on this computer" means that the program is missing or doesn't work.

The effect is the same in both cases. Any sign-in that needs a password, a one-time code, or a key passphrase fails. Claude Desktop also loses the ability to reconnect by itself with a saved password. The fix depends on which card you see and on your operating system.